Before his team adds anything to Claude, Devraj, an engineering lead at a logistics firm, writes down every tool that it brings along. A colleague has asked to connect Claude to apps on the Internet Computer (ICP), so he needs the full inventory for that request.

The integration is ICP MCP, which appears on the Claude marketplace under the name Internet Computer. Its listing names 12 tools:

```
candid_syntax_guide
canister_query
canister_update_call
get_app_principal
get_canister_api_doc
get_canister_candid
get_canister_oql_schema
icp_deploy
icp_deploy_upload
icp_oql_guide
list_app_accounts
open_app
```

The listing gives these names without individual descriptions. It does describe what ICP MCP does as a whole: discovering apps and their services, querying app data, making authorized updates, and creating and deploying new ICP apps. Devraj adds two conditions from the listing to his notes: existing apps must explicitly enable agent access, and financial transactions are unsupported.